Picking the right rule is the client's job when a workload exchanges its JWT for an Anthropic access token to call the Claude API. An issuer may carry separate rules for different teams, namespaces, or permission levels, yet Anthropic does not look through them for one that happens to fit. It checks the JWT against the match criteria of the rule named in the exchange request. Workload Identity Federation works this way because federation rules are evaluated by their `fdrl_...` ID.